**Q: Background subagent, Python Agent SDK. Is `resolvedModel` the starting model or a later one?**

It is the model in use at the moment the agent moved to the background. When the `Agent` tool's output has `status` set to `"async_launched"`, the variant for background tasks, `resolvedModel` is taken at that transition, so a model swap that happened before backgrounding is reflected in it. This backgrounding-time behavior requires Claude Code v2.1.212 or later. The `"completed"` variant uses the same key with another meaning: there, `resolvedModel` names the model the subagent started on. Code that reads the field from `UserMessage.tool_use_result` should check `status` before interpreting it.